Zsofia has a dozen ideas for improving the prompt behind an agent that reorganizes a museum's collection database, now running on Claude Fable 5.2. She does not know which idea to try first, and she would rather start from wording that already exists than draft every instruction from nothing.

The prompting guide for Claude Fable 5.2 and Claude Mythos 5.2 addresses both problems:

```
https://platform.claude.com/docs/en/build-with-claude/prompt-engineering/prompting-claude-fable-5-2.md
```

This Claude Platform page supplies prompt text along with its advice, so she has wording to begin from. It also states the order in which to apply the advice, which settles her question about sequence. Zsofia reads the page, notes the stated order, and revises her prompt in that order. The same guide would serve her if the agent ran on Claude Mythos 5.2.